**Worked example: routing an ambiguous request with `zoom-general`**

Suppose a developer using the partner-built Zoom plugin for Claude (from `anthropics/knowledge-work-plugins`) writes: "We want to automate our Zoom work and have an AI agent help with it, including our whiteboards." The steps below apply the rules of `zoom-general`, the plugin's cross-product routing skill.

**Step 1: clarify.** The prompt could mean Zoom's REST API or Zoom's MCP (Model Context Protocol) tooling. For a prompt that fits both with similar confidence, the skill calls for a single short clarifier before anything is executed: "Do you want deterministic REST API automation, AI-agent MCP tooling, or a hybrid of both?" Choosing REST would lead to `zoom-rest-api`, and choosing MCP would lead to `zoom-mcp`.

**Step 2: take the answer.** The developer says hybrid, so the route is `zoom-rest-api + zoom-mcp`. This is the pairing that the skill assigns to enterprise AI architecture with a stable core and an adaptive AI layer, and the one it prefers when stable automation and AI-driven interactions are both needed. Core system actions run through the APIs. Curated AI tools and context are exposed through MCP.

**Step 3: check the client.** The skill says Zoom's MCP remote server works over Streamable HTTP/SSE and that this path suits a target client or agent that supports MCP transports, with Claude and VS Code as its examples.

**Step 4: place the whiteboard work.** General MCP work starts at `zoom-mcp`, the parent entry point, while Whiteboard-specific MCP requests go to `zoom-mcp/whiteboard`. The skill notes that Zoom-hosted MCP access is evolving and that Zoom's docs indicate product-scoped servers, for example Meetings, Team Chat and Whiteboard.